Thirty days is the furthest ahead that Claude can schedule a template message when it sends through the Sent connector. Such a message may go to a single recipient or to many, and it travels on SMS, WhatsApp or RCS, either because the user picked that channel or because smart routing selected it. Opted-out recipients are blocked automatically, while messages sent with Sent reach real recipients.